**Bug triage: four tickets against a remote session importer**

An internal importer at a Claude Enterprise organization reads cloud sessions from the Compliance API: metadata from `GET /v1/compliance/apps/sessions/remote`, transcripts from `GET /v1/compliance/apps/sessions/remote/{session_id}/messages`. Four tickets came in, and each traced back to an assumption in the importer.

**Ticket 1: crash while reading `user.id`.** The record was agent-owned. Such sessions have `user` set to `null` and an `agent_id` prefixed `cagt_`; user-owned sessions have the reverse, and only one of the two fields is ever set. The fix checks `user` first. It also accepts a `null` `email_address`, which appears when the owner is no longer a member of an organization the key can read.

**Ticket 2: blank "started by" column.** Two harmless cases explained it. User-owned sessions leave `started_by_user` `null` and name the person in `user`. Agent-owned sessions fill it only when a human starter is recorded, so a Claude Tag session can lack it.

**Ticket 3: 404 on a session just listed.** Its `status` was `pending`, meaning provisioning had not finished and no transcript existed. The importer now defers these sessions and fetches them later. The other statuses are `active`, `paused`, `archived` and `failed`. Deleted sessions never appear in the list.

**Ticket 4: strict validation flagged as a risk.** The parser rejected any record that did not match a fixed schema. Because new statuses and product surfaces continue to ship, it now stores unrecognized `status` and `product_surface` values as received and ignores fields it does not expect.